To learn how many tokens a Claude API request's messages, system prompt and tools add up to, read one number from the token counting response. The three parts are reported as a single total, in a body such as this one, sent with HTTP status 200:

```json
{"input_tokens": 2095}
```

The numeric field is named `input_tokens`, and it is the only field of the `MessageTokensCount` object. The endpoint that returns that object is `POST /v1/messages/count_tokens`.